**Help desk thread: "My Managed Agents call failed and all I logged was 'error'"**

*Ticket.* Our nightly job calls Claude Managed Agents (beta, header `managed-agents-2026-04-01`). It failed twice last night. We log the `type` field of the response body, and both entries say `error`. What happened?

*Reply.* Your logger reads the wrong level. Managed Agents uses the standard Anthropic API error format, and that body contains `type` twice:

```json
{
  "type": "error",
  "error": {
    "type": "invalid_request_error",
    "message": "Description of what went wrong"
  },
  "request_id": "req_011CRv1W3XQ8XpFikNYG7RnE"
}
```

The top-level value is just the label `"error"`. The category of the failure sits one level down in `error.type`, and `error.message` beside it explains the problem in words.

*Ticket.* Fixed. Tonight's run shows a 529 and, from a second worker, a 403.

*Reply.* Those need different responses. Status 529 is `overloaded_error`: the service is overloaded for the moment, and the job should try again with backoff. It is one of two documented 5xx types. The other is `api_error`, status 500, which reports an internal server error.

The 403 is `permission_error`. The key that the second worker sends lacks permission for the operation it attempted. Had the key been absent or invalid, you would have seen 401 with `authentication_error` instead, so check what the key may do rather than whether it was sent.

*Ticket.* If we see a 500 and want Anthropic to look at it, what do we send?

*Reply.* Include the top-level `request_id` from that response. Anthropic uses it to follow the request from end to end, so add it to your log line now.